An investigator sees two procedures billed together with modifier 59 and asks what written rules are consulted when deciding whether the pair was clinically distinct.

In Anthropic's anthropics/healthcare fraud-detection skill, detector D2 draws on NCCI Procedure-to-Procedure edits, and its findings then go through adjudication, the step where judgment calls are weighed against policy text. Two CMS documents support it: `policy/mln1783722.txt`, the MLN document on modifier 59, and `policy/ncci-policy-ch1.txt`, the prose of NCCI Chapter 1. Both originate as PDFs at addresses of this form:

```
cms.gov/files/document/<slug>.pdf
```

Their cadence is static, so they have no scheduled refresh like the quarterly edit tables. They are occasionally renumbered, however, which means a saved address for either PDF can go out of date.